# Workflows and Agents in Claude Applications

An application built with Claude will often face a task that a single request cannot complete. The job has several stages, and something must determine what those stages are and the order in which they run. Two strategies exist for handling such complex, multi-step processes: workflows and agents.

A **workflow** is a series of calls to Claude that solves one specific problem by following steps fixed ahead of time. The developer decides the sequence in advance and writes it in code. Claude is called along the way, but the route from input to result is predetermined.

An **agent** divides the responsibility differently. The developer gives Claude a goal and a set of tools, and Claude is expected to work out how to reach the goal with those tools. A developer who has ever supplied Claude with tools and left it to figure out how to finish a task has already seen an agent in action.

| | Workflow | Agent |
|---|---|---|
| What the developer supplies | A predetermined series of steps | A goal and a set of tools |
| Who determines the path | The developer, beforehand | Claude, using the tools provided |

Choosing between the two comes down to how well the developer understands the task. Writing a predetermined series of steps requires knowing what those steps are, so a well-understood task points toward a workflow. When the task or its parameters are uncertain, an agent is the fitting strategy.